Identical requests sent from two workspaces can produce different results: one response holds a remote tool's screenshot, the other holds a `text` block saying an image was left out. Account configuration is one possible reason. If the organization or workspace uses customer-managed encryption keys, Access Transparency or zero data retention, images from Model Context Protocol (MCP) tools can be dropped from Claude Messages API responses that use the MCP connector (beta), even when `mcp-client-2026-11-21` is sent.